**The credential table I work from has columns for federation, login and API keys, but none for `auth_token`. Which one applies?**

Look at where the token originated. In the Anthropic Terraform provider on the Claude API, a token set in the provider block's `auth_token` argument or in the `ANTHROPIC_AUTH_TOKEN` environment variable isn't a credential type of its own. It counts as the credential it came from, so a token that came from a login follows the login rules: default scopes for Managed Agents resources, `--scope org:admin` for organization resources.

A token obtained through the federation environment variables counts as a federation profile. Its rule needs `workspace:developer` for Managed Agents resources or `org:admin` for organization resources.